**Q: My Managed Agent just read a URL, and I never configured any fetch tool. How? Also, where do I set citations for it?**

In Claude Managed Agents, web fetch is part of the agent toolset and is on by default, so the agent could retrieve the page without any setup from you. You can't set citations there: the Managed Agents form of web fetch comes without `max_uses`, `citations` or `cache_control`.

The Messages API works the other way around. Web fetch is enabled when you add a `web_fetch` tool to the request's `tools`, as in this Python example:

```python
import anthropic

client = anthropic.Anthropic()

response = client.messages.create(
    model="claude-opus-5-6",
    max_tokens=4096,
    messages=[
        {"role": "user", "content": "Read https://example.com/changelog and list the fixes."}
    ],
    tools=[{"type": "web_fetch_20260318", "name": "web_fetch"}],
)
```